A Teams message that Claude posts, a file that it writes, or a calendar change that it makes in a work or school Microsoft account currently carries no tag showing that an agent did it. Email is handled differently. When Claude sends one using the Microsoft 365 connector's write tools, which an admin has to enable, the email includes a message header that identifies it as agent-initiated.